Every night, a Ruby task for an online bookstore records the IDs of the message batches that its review-tagging pipeline has submitted. The report never shows more than twenty entries, although the team has submitted many more.

The cause is pagination: list methods in the Claude API return results one page at a time, and the task only read `page.data`, which holds the current page. The Anthropic Ruby SDK attaches an auto-paginating iterator to each list response. Calling `auto_paging_each` walks the items and requests further pages when they are needed, so no manual paging code is required.

```ruby
anthropic = Anthropic::Client.new
page = anthropic.messages.batches.list(limit: 20)

# One item from this page only:
puts(page.data[0].id)

# Every item, across pages:
page.auto_paging_each do |batch|
  puts(batch.id)
end
```

`page.data[0]` remains the right choice when the task needs just a single item from the page already fetched.